"Engineers, agents, and Black Friday: what Shopify learned at peak" is a webinar listed on claude.com for December 3, 2026, from 11:20 to 11:50 AM PT. Its featured speaker is Farhan Thawar, VP and Head of Engineering at Shopify. In the half-hour session, Thawar shares what the Black Friday weekend showed about three parts of the company: Shopify's systems, its people and its agents.